**Q: Are hooks and deny rules in Claude Code only for scary stuff like production deploys? My rules feel too small to bother.**

Small, niche rules are typical candidates. Auto mode already blocks dramatic actions like a production deploy. Deterministic controls, which you configure and Claude Code applies instead of the model, are for any rule you don't want left to Claude's judgment. Usually that is something specific to your project:

* Never edit the generated client in `src/gen/`
* Always run the license-header script after creating a file

You could write either one in `CLAUDE.md` or your prompt, and Claude would follow it nearly every time. Whether it follows the line on a given turn would still be Claude's call, however strongly you worded it.